Support, in the context of a Claude model migration, is where a developer turns after hitting a problem while switching an application from a previous Claude version to a newer one. Anthropic's invitation is broad: it applies to any issue encountered during the migration. It holds whether the destination is Claude Fable 5.2, Claude Mythos 5.2, Claude Opus 5.6, Claude Sonnet 5.6 or Claude Haiku 5.5.